**`--google-cloud-project` and `--google-cloud-workspace-id` as triggers in `ant`**

`--google-cloud-project` and `--google-cloud-workspace-id` give the `ant` CLI a project ID and a workspace ID. Either one, or `--google-cloud-location`, also causes the CLI to use Claude Models on Google Cloud (Anthropic managed). The fourth flag, `--google-cloud-base-url`, lacks that effect, and so does the `GOOGLE_CLOUD_PROJECT` environment variable. Combining those last two still leaves the CLI off the Google Cloud offering.